**Still being asked for approval despite Always allow or Auto**

A Claude user who has marked a connector tool **Always allow**, or switched the conversation to the **Auto** permission mode, would normally expect the approval question to be skipped. It can keep appearing when the tool is able to make changes and the account is on a Team or Enterprise plan. Removing the question in that case depends on an admin allowing it, because the organization's setting applies alongside the user's own choices.